**Multiple pooled budgets for one developer (Claude apps gateway)**

Pooled budgets are monthly limits that a whole group spends against, and a developer on a Claude apps gateway can belong to several groups that have one. In that case the gateway tries the budgets in order and counts each request against the first whose spend is below its limit. When every one of the developer's budgets is used up, the request is refused. The order is set by `admin.pooled_conflict_rule` in `gateway.yaml`, which requires v2.1.319 or later.